Two engineers at a veterinary scheduling company disagree about a planned agent that writes and runs code. One builds on AWS, the other on Google Cloud, and each assumes that the other's platform rules out Anthropic's hosted containers. Neither assumption holds. Claude Managed Agents, including its cloud sandboxes (isolated Linux containers on Anthropic-managed infrastructure), is offered on three platforms:

- Claude API
- Claude Platform on AWS
- Claude Models on Google Cloud (Anthropic managed)

The status is beta on all three, so switching platforms does not get the team a non-beta version. The beta header for Managed Agents is `managed-agents-2026-04-01`. Supported models include `claude-opus-5-6`, `claude-sonnet-5-6` and `claude-haiku-5-5`, among others. The engineers can settle on either cloud, or on the Claude API, and should record the beta status in their plan.